**Q: Where's the toggle for letting Claude into a project from my other projects?**

It's in the project you want Claude to read, not the project doing the reading. For Claude Code Projects (public beta), go to claude.ai/code or the desktop app, open that project's **Project settings > General**, and switch **Let Claude access this project from elsewhere** on or off.

While the setting is on, Claude in all your other projects can access the project, and Claude Duet can access it as well. This kind of cross-project access is available on Pro, Max, and Ultra plans, and each project has it off by default.